Enterprise Frontier Safeguards (EFS), in beta on Claude Platform on AWS, cannot be combined with some Anthropic access programs. Because of that restriction, tell your Anthropic account team or Anthropic support which programs your organizations use. One pairing is confirmed as allowed: an organization can use EFS together with the Cyber Verification Program.